**Q: I skimmed the `.mcp.json` in the plugin-structure skill's advanced example. All of its MCP servers run on Node, right?**

Only two of the three do. In the enterprise-devops sample (plugin-dev plugin, anthropics/claude-plugins-official), `kubernetes` and `github-actions` use `node` as their command, while `terraform` uses `python`. The file has a top-level `mcpServers` object, and each named server inside it has `command`, `args` and `env` fields. Here is the file cut down to the Python entry:

```json
{
  "mcpServers": {
    "terraform": {
      "command": "python",
      "args": ["${CLAUDE_PLUGIN_ROOT}/servers/terraform-mcp/main.py"],
      "env": {
        "TF_STATE_BUCKET": "${TF_STATE_BUCKET}",
        "AWS_REGION": "${AWS_REGION}"
      }
    }
  }
}
```